**Q: If I set the Anthropic Rust SDK's logging to trace, will my prompts end up in the logs? I heard it redacts everything sensitive.**

They will, because the redaction is narrower than that. At `trace`, the `anthropic::http::body` target of the `anthropic` crate (public beta) logs request bodies, along with response bodies that are not streamed. It redacts known secret fields of JSON, but prompts and personal data are written as they are.

To keep the rest of the crate's trace output while leaving bodies out, switch that one target off with this filter:

```text
info,anthropic=trace,anthropic::http::body=off
```

The filter sets `info` as the general level, raises the `anthropic` targets to `trace`, and disables the body target.